**My lead asked what a daily Security posture reconciliation actually produces. What do I tell her?**

It produces two things. First, it shows what your SIEM (security information and event management) store is missing, by comparing the attestation activities you stored from the Compliance API's Activity Feed with the results that the Security posture endpoint returns right now. Second, it sorts the differences so you know which ones need a person, since many mismatches are expected and require no review. The check runs once a day.

It is only worth building if you depend on the stored activities. An integration that does nothing beyond reporting current results from the endpoint does not need the comparison.